**Pings from Kubernetes sandboxes**

Pings are a possible route for data to leave a sandbox in self-hosted Claude Managed Agents on Kubernetes. Some network plugins let pings bypass network policies, so a policy that restricts other traffic may not stop them. Whether a cluster is affected depends on its plugin. Check that pings are blocked when you upgrade to 0.20.0.